Get User is an endpoint of Anthropic's organization API that retrieves a member of the organization by user ID. The ID goes in the path, in place of `{user_id}`, and the method is GET:

```
GET /v1/organizations/users/{user_id}
```

Its path is the same one used by Update User (POST) and Remove User (DELETE), so the HTTP method is what marks this call as a retrieval.